**Two `thinking` blocks in a row before a tool call. Duplicate?**

*Claude Opus 5.5, and the signatures differ.*

They are separate blocks doing different jobs. The first is reasoning, and the second is a progress update (beta), the short note Claude Opus 5.5 writes between tool calls. An update is a `thinking` block of its own, with its own signature. It follows any reasoning block and sits directly ahead of the `tool_use` or `server_tool_use` block it introduces.

Here, the reasoning block is empty and the update has text:

```json
{
  "content": [
    {
      "type": "thinking",
      "thinking": "",
      "signature": "EqMBCkYICxIM..."
    },
    {
      "type": "thinking",
      "thinking": "Tokens in auth.py last an hour. Checking whether session.py refreshes them.",
      "signature": "Es8CCkYICxIM..."
    },
    {
      "type": "tool_use",
      "id": "toolu_01A09q90qw90lq917835lq9",
      "name": "read_file",
      "input": { "path": "session.py" }
    }
  ]
}
```